**The `description` field of a Claude Code plugin agent**

`description` is a required frontmatter field that defines when Claude should trigger an agent in a Claude Code plugin. The agent-development skill in the plugin-dev toolkit says of it, "This is the most critical field", and gives the reason: the description is loaded into context whenever the agent is registered, so the harness can decide when to dispatch the agent.

```yaml
description: Use this agent when [conditions]. Typical triggers include [scenario 1 in prose], [scenario 2 in prose], and [scenario 3 in prose]. See "When to invoke" in the agent body for worked scenarios.
```